**Will the API eventually time out a job that hangs?**

*One of our remote jobs sometimes never returns. Claude has ended its turn, and I assumed the Claude Messages API would expire the call for me.*

It won't. With async tools, the API measures no timeout and reads a call's state only from the conversation. Pick your own limit, longer than your slowest tool takes, and end the running calls when it passes.

To end one, write a `failed` result whose `content` starts with the job ID, adds any unsent output, and closes with the sentence shown here:

```json
{
  "type": "tool_result",
  "tool_use_id": "toolu_09",
  "content": "Job 44. This tool call was stopped before it finished. Its outcome is unknown.",
  "status": "failed"
}
```

That only informs Claude. Stop the actual work in your own code.